An agent that drafts grant applications does its analysis on Claude Fable 5.2, then passes the conversation to a different model for the final formatting. It also retries on another model now and then. The developer wonders whether those turns can see the analysis-stage reasoning.

Usually they can't. When a conversation leaves Claude Fable 5.2 or Claude Mythos 5.2, the Claude API removes their thinking blocks for any turn that runs on another model. Claude Opus 5.6 is the one exception, and a switch between Claude Fable 5.2 and Claude Mythos 5.2 also keeps the reasoning.

The dropping rule extends to retries on Claude Fable 5.2's permitted fallback targets. If the formatting step needs the reasoning, the developer should run it on Claude Opus 5.6 or stay on Claude Fable 5.2.